**Q: My old PHP code sends the message format for structured outputs in `output_format`. Isn't that where it goes?**

That placement changed. Version 0.5.0 of the Anthropic PHP SDK (anthropic-sdk-php), released on 2026-01-30, migrated to sending the message format in `output_config` rather than `output_format`. The same release added support for Structured Outputs in the Messages API.

The feature had an earlier stage in PHP: the structured outputs beta was first supported in version 0.4.0, released on 2025-11-24. When moving to 0.5.0 or later, expect the format to be sent in `output_config`. Version 0.7.0 (2026-03-16) later added structured output helpers for messages.